A support team head added several agents last quarter. Tickets get worked quickly, yet the queue awaiting his approval keeps growing, and he asks whether more agents would clear it.

Rakuten met this pattern when it ran agents in every function around the clock. According to Anthropic's July 2026 article about Rakuten's use of Claude, the company's agents closed issues roughly 10x faster across every domain, but the number of tasks the organization took on kept rising. Human judgment became the new constraint.

The reasoning is that adding more agents does not add judgment. The faster the agents run, the more an organization's progress depends on a person closing the loop. On that account, the support head's bottleneck is his own decision-making capacity, which additional agents would not enlarge.